**PKCE and `state` for Zoom mobile and SPA apps**

PKCE (Proof Key for Code Exchange, RFC 7636) is required for public clients, according to the `zoom-oauth` skill of the partner-built Zoom plugin in Anthropic's knowledge-work-plugins repository. The skill defines a public client as one that can't keep secrets, and it places mobile apps and single-page apps (SPAs) in that group. For those Zoom apps it lists `concepts/pkce.md`, the complete code in `examples/pkce-implementation.md`, and `concepts/state-parameter.md`, which covers the OAuth `state` parameter used for CSRF protection.